# Complete and minimal: two demands of tracked-change review

A reviewer who marks up a document can fail by missing a change or by marking more than changed. The docx skill, printed in Anthropic's November 19, 2025 article on how to create Skills, addresses both in the redlining workflow it gives Claude for tracked changes in Word files.

Completeness is flagged as critical: ALL changes must be implemented systematically. To support this, the workflow lets Claude plan a comprehensive set of changes in markdown before touching OOXML, the XML inside the .docx file. The planning copy comes from pandoc, with existing tracked changes preserved:

```bash
pandoc --track-changes=all path-to-file.docx -o current.md
```

The markdown copy has one limit. Its line numbers don't map to the XML structure, so the skill forbids using them to find a change. Claude is to rely instead on section or heading numbers, paragraph identifiers where paragraphs are numbered, grep patterns with unique surrounding text, or structural landmarks such as the signature block.

Restraint is covered by the principle called "Minimal, Precise Edits". Only text that actually changes is marked, and a replacement is split into [unchanged text] + [deletion] + [insertion] + [unchanged text]. The skill gives two reasons: repeated unchanged text is harder to review, and it appears unprofessional.

The final verification works on the packed document, converted with the same pandoc option:

```bash
pandoc --track-changes=all reviewed-document.docx -o verification.md
grep "original phrase" verification.md  # Should NOT find it
grep "replacement phrase" verification.md  # Should find it
```

The first search should come back empty and the second should find the new wording. Claude then confirms that the edits introduced no unintended changes.